Greater than 90% accuracy on complex tasks that turn natural language questions into SQL queries is the headline number in Anthropic's case study on Snowflake. The measurement comes from internal benchmarks. It is credited to Snowflake working with Claude, with no model version stated beside the figure; elsewhere in that case study, Snowflake singles out Claude 3.5 Sonnet.